**Keeping billing and data terms under an Anthropic agreement**

Suppose a customer deploys Claude Desktop on 3P (the third-party mode, where the customer selects the inference provider) and wants its Anthropic agreement to cover what it pays for inference, the data terms, and Anthropic's processing of conversation data. That is the arrangement that results from configuring the Anthropic API (Claude API) directly as the provider.